While connecting Sentry to Claude Tag, you may see a box in the connect form offering to include a plugin; keep it selected. The offer may not appear, and Claude still needs to know how to call Sentry's API in that case. The place to go then is the Skills and plugins tab in Claude Tag's settings, where you add the Sentry plugin yourself.